The header of a board-game café's rules-explainer bundle currently reads `name: Claude_Rules Helper`. The developer picked it because it looks friendly, and now wants to upload the folder.

The folder is a custom Agent Skill for Claude Platform, and the `name` field in its `SKILL.md` YAML frontmatter has strict rules. It may be at most 64 characters long. Only lowercase letters, numbers and hyphens are allowed. XML tags are not permitted, and neither are the reserved words `anthropic` and `claude`.

The draft fails on its capital letters, its underscore and its space, and lowercasing it to `claude-rules-helper` would still leave a reserved word in place. This one passes:

```yaml
name: board-game-rules-helper
```

A friendlier label can go in the optional `display_name`, which is set when the Skill is created and allows up to 255 characters.